**cognee-forget**

`cognee-forget` is the deletion component of the Cognee Memory plugin for Claude Code. It removes data stored in Cognee memory and is meant to be used when the user asks to forget, delete or remove something from memory. The plugin's listing gives two sample requests: "forget what we talked about tennis" and "delete that from memory".